**Ticket replies: four requests about cleanup on an EFS bucket**

A storage team runs an Amazon S3 bucket for Enterprise Frontier Safeguards (EFS), created with the Terraform file from the Claude Console. Its answers to four tickets follow.

**"Add a rule that expires everything under `media/`."** Declined. An extra expiry rule, like a missing required rule, makes the bucket fail "Test setup" (the Console's check) or a later check. The file defines eleven lifecycle rules. Eight are fixed, and only the three for transcripts and review files read `transcripts_expiry_days` or `review_expiry_days`.

**"Confirm that leftovers are already cleaned up."** They are. Noncurrent versions under `slab/`, `media/` and `inventory/`, and under those folders inside `safeguards-data/`, go after 3 days. Current inventory reports go after 14. Incomplete multipart uploads anywhere in the bucket are aborted 7 days after initiation, and `anthropic-expire-delete-markers` sets `expired_object_delete_marker = true` bucket-wide.

**"Purge an old version under `slab/` today."** The request would be refused for any principal: the bucket policy statement `NobodyHardDeletesSlabVersions` denies `s3:DeleteObjectVersion` there and under `safeguards-data/slab/`. Lifecycle expiry removes the noncurrent version after 3 days. Someone emptying the bucket has to take that statement out first.

**"Raise `review_expiry_days` so that summaries last longer."** It will not carry them past the transcript limit. A file under `review-summaries/` matches `anthropic-efs-review-expiry` (prefix `review-`, with `review_expiry_days` for current and noncurrent versions alike) and also this rule, and the shorter limit wins:

```hcl
rule {
  id     = "anthropic-efs-review-summaries-expiry"
  status = "Enabled"
  filter {
    prefix = "review-summaries/"
  }
  expiration {
    days = var.transcripts_expiry_days
  }
  noncurrent_version_expiration {
    noncurrent_days = 3
  }
}
```

Files in `transcripts/` follow the same counts. Change `transcripts_expiry_days` (default 28) only if Anthropic gives you another number.